# Decision guide: how should your team monitor Claude activity?

Anthropic's Compliance API exists so that an organization can monitor, audit, and meet compliance requirements for its Claude usage with its own tools. Three questions decide how a team gets there.

**Is this the right API for your organization?**
It is if you are an Enterprise plan organization, or a Claude Platform customer in Claude chats. If you are on Claude for Government or another of Anthropic's dedicated government deployments, a separate Compliance API serves you instead.

**Will you call the API yourself or use an integration?**

- *Call it directly* when you want your own software to pull the data. The endpoints and setup instructions are in the Compliance API documentation on Claude Platform Docs.
- *Look for an integration* when your team already works in a security or compliance platform. Such platforms have built integrations on top of the Claude Compliance API, which lets a team watch Claude activity inside the tools it uses today. Check whether your platform is among them before writing your own client.

**Who has to switch the API on?**
In a Claude Enterprise organization, that is the Primary Owner and no one else, working from Organization settings > API. A project led by an Owner or an Admin therefore needs the Primary Owner's involvement before it can proceed. Organizations linked to a parent are an exception to the local rule: the parent's Primary Owner enables the API, or, when the parent is enrolled in Centralized Management, a parent Owner does.